An empty Harness Changes panel with no error message appears in a `/claude-api build-eval` report when a Claude app's eval gains a `v1/` directory without the files that describe the edit. This holds whether `v1/` was created manually or by `/claude-api hillclimb`. Since nothing fails, the gap is easy to miss. The files to check are `change.md` for the rationale, `change.patch` for the diff, and the before/after snapshot pair for each edited file.